**Tightening, unblocking, or undoing Microsoft 365 tool settings in Claude**

On Team and Enterprise plans, a member who wants more caution than the organization requires for a Microsoft 365 connector tool may pick a stricter personal setting. An admin who wants a blocked tool working does so by choosing either **Always allow** or **Always ask** in its row. When the admin would rather take back a choice altogether, the control in that same row is **X**, whose name is **Use connector default**.